A 400 error reading "omit the field instead" on a Claude Managed Agents vault (beta) call means an explicit `null` was sent where a value should have been left out. Another 400 comes from a create or update that would leave an `environment_variable` credential with both `header` and `body` substitution off, since one location at minimum must stay on. Both errors trace back to `injection_location`, and the `null` rule covers that object as well as each of its two boolean fields.